**Kotlin LSP (Claude marketplace plugin)**

Kotlin LSP is a plugin listed in the Claude marketplace. It provides Claude with real-time code intelligence for the Kotlin programming language, and it does so through kotlin-language-server. The listing names four capabilities that the plugin offers: instant diagnostics, go-to-definition, find references and type info. The listing's own summary of the plugin opens with the words "Real-time Kotlin code intelligence for Claude".